Cleaning up a public library's catalog takes an agent hundreds of tool calls: merging duplicate records, fixing author names, flagging missing editions. To keep librarians informed, the harness built for Claude Opus 4.6 counts calls and, after every third one, forces the model to post a status message.

That counter should go when the agent moves to Claude Opus 5.6, which writes its own progress updates during long agentic tasks. A harness built for Claude Opus 4.6, 4.5 or 4.1 that forces status messages on a schedule should prompt for progress updates instead.

In the library's case, the developer removes the every-three-calls rule and describes the wanted updates in the prompt, for example:

```text
As you work through the catalog, give the librarians brief progress updates: what you have merged or fixed so far, and what comes next.
```